133,000 is the number of US foundations that one Claude marketplace listing says its users can research. The information on offer, by the listing's description, consists of IRS 990 financials and key officers. A person looking into an American foundation's finances or leadership from within Claude would find this feature advertised for the grant discovery plugin named Granted.